**Q: I heard Claude Code 2.1.70 made Remote Control poll far less often. Doesn't that mean a dropped connection takes up to ten minutes to come back?**

No. Claude Code 2.1.70 did reduce the Remote Control `/poll` rate to once per 10 minutes, down from every 1–2 seconds, but the slower rate applies only while the session is connected. Anthropic's changelog for the release states that reconnection is unaffected, because losing the transport (the underlying connection) immediately wakes fast polling. The benefit was on the server side, where Anthropic reported that the change cut load by about 300×.